Norwegian Bank Investment Management (NBIM), which manages Norway's sovereign wealth fund, involved its leadership directly in its Claude rollout. Anthropic's financial services guide to building autonomous AI agents says that CEO engagement proved critical. To drive cultural adoption of AI, NBIM's leadership regularly put the same question to employees: "How have you used AI today?"